**Q: The Claude API disabled our telemetry destination by itself. I believe I can bring it back with an update instead of deleting and recreating it. Is that so?**

Yes. Every automatic disable of a telemetry destination, the OpenTelemetry destination registered through the Claude API's beta Telemetry Destinations endpoints, is reversible with an update that sets `state` to `enabled`:

```
POST /v1/organizations/telemetry_destinations/{destination_id}
```

That holds for all three automatic reasons: `sustained_failure`, `invalid_address` and `redirect`. A related rule covers the opposite update. Setting `disabled` on a destination that is already disabled keeps the existing reason, so a destination disabled for `redirect` still shows `redirect` afterward.